Claude Fable 5.2 supports the Resumable Messages beta on two of the three AWS options. It is listed on Claude Platform on AWS and on Amazon Bedrock (bedrock-runtime), the latter through InvokeModel only and not in AWS GovCloud. The list for Amazon Bedrock doesn't include it, and the newest Fable model there is Claude Fable 5.1. Resumable Messages let one assistant turn span several Messages API requests by means of a resumption token.